# Worked example: reading the response from Update API Key

The reference call for the Claude API's Update API Key endpoint authenticates with a Bearer token in the `Authorization` header and posts an empty JSON object, which is valid because both body parameters are optional:

```bash
curl https://api.anthropic.com/v1/organizations/api_keys/$API_KEY_ID \
    -H 'Content-Type: application/json' \
    -H 'anthropic-version: 2026-10-21' \
    -H "Authorization: Bearer $ANTHROPIC_API_KEY" \
    -d '{}'
```

The example HTTP 200 response is an `APIKey` object:

```json
{
  "id": "apikey_01BcDeFgHjKmNpQrStUvWxYz",
  "created_at": "2024-10-30T23:58:27.427722Z",
  "created_by": {
    "id": "user_01WxYzAbCdEfGhJkMnPqRsTu",
    "type": "user"
  },
  "expires_at": "2024-10-30T23:58:27.427722Z",
  "key_type": "user",
  "name": "Developer Key",
  "partial_key_hint": "sk-ant-api03-R2D...igAA",
  "principal": {
    "type": "user_actor",
    "user_id": "user_01WxYzAbCdEfGhJkMnPqRsTu"
  },
  "scope": {
    "type": "workspace",
    "workspace_id": "wrkspc_01AbCdEfGhJkLmNpQrStUvWx"
  },
  "status": "active",
  "type": "api_key"
}
```

**What kind of object is this?** The top-level `type` says `"api_key"`, and the `id` starts with `apikey_`.

**How does the key itself appear?** It shows up in shortened form, under `partial_key_hint`, with the middle replaced by three dots.

**Which user is involved?** Two nested objects point to a user. `created_by` pairs an `id` beginning with `user_` with `type: "user"`, while `principal` pairs `type: "user_actor"` with a `user_id`. In this example both hold the same user ID, and `key_type` is `"user"`.

**What is the key's scope?** The `scope` object has `type: "workspace"` and a `workspace_id` whose prefix is `wrkspc_`.

**What else is reported?** Two timestamps, `created_at` and `expires_at`, plus the key's `name` (`"Developer Key"`) and `status` (`"active"`).